**Q: I called the project document `/metadata` route in the Claude compliance API expecting to read the document, and there's no text anywhere in the JSON. Did I miss something?**

You didn't miss anything: that route never returns the document's words. `GET /v1/compliance/apps/projects/documents/{document_id}/metadata` supplies descriptive fields only, such as `filename`, `md5` and `size_bytes`. To read the text, call its sibling endpoint in the Claude API, which has the same path without the final segment:

```
GET /v1/compliance/apps/projects/documents/{document_id}
```

That sibling returns the document text in its `content` field. Use the same document ID for both calls, picking `/metadata` when you want facts about the document and the shorter path when you need what it says.